**An exact match that stops matching after Claude Opus 4.1**

A tool that looks up a value by exact string may start missing once the application moves from Claude Opus 4.1 to Claude Opus 5.6, even though the visible text looks right. A newline at the start or end of the value can be responsible. Review every tool that depends on exact matching, because Claude Opus 5.6 preserves leading and trailing newlines in the string parameters of its tool calls.